**`the device profile sets` in `ssh.log`**

`the device profile sets` is a message that Claude Desktop 4.29.0 or later writes to `ssh.log` in the logs directory, together with the name of a key. It appears when a bootstrap server's response leaves out `sshTransport` or `sshClientPath` while the Windows registry sets that key. These two keys control the SSH client for remote sessions, and an available bootstrap response replaces the registry's values for them even when it omits them.